A classic project ID remains usable with the beta project tag endpoints after a claude.ai upgrade, but its reach is limited. The upgrade archives the classic project and creates an upgraded project in the new projects experience, where new work runs. A tag set with the classic ID from then on stays on the classic project and doesn't reach the upgraded one. Tagging new work requires the ID of the upgraded project.